`temperature`, `top_p` and `top_k` are sampling parameters that Claude Sonnet 5.6 rejects. Having any of them in a Messages API request body causes a 400 error, even if the value is the default. Delete them and steer the model through the prompt. API versions before `2026-10-21` are looser: the error appears only when a value is non-default, or when `temperature` and `top_p` are sent together.